To make AI adoption stick, two responsibilities were assigned to specific owners at one roofing company: building and securing the system connections, and deciding where money goes first. The first belongs to an AI Architect in the IT department. The second belongs to an executive steering committee, whose monthly meetings direct spending toward the highest-payback work first. This is the structure at TAMKO Building Products, whose CEO David Humphreys told Anthropic that the company treats AI like any other operational priority.